# What a lab receives under the Claude Team plan for scientists

The Claude Team plan for scientists is Anthropic's offer for verified academic and nonprofit research groups, and it contains everything in the regular Claude Team plan. Access is bought in seats, with a minimum purchase of 1 seat. For the research itself, members get Claude Science, Anthropic's workbench for scientific research, along with Code, Cowork, file creation and built-in plugins for research databases. For working as a group, the plan provides shared projects, single sign-on, and central billing and administration.

Anthropic also makes a commitment about data on this plan. It states that Claude does not train on users' conversations, uploaded files or research data, and that unpublished findings, grant drafts and proprietary datasets stay private. A team's admins can configure its data retention policies.

Some ambitious projects need more credits than a seat supplies. For those, Anthropic runs a grant program named AI for Science. A group on the plan can apply to it for extra usage or API credits that support months of sustained work. Support requires an application, which is reviewed on merit.

A customer whom Anthropic quotes on the plan's page described the effect on one academic team: "'I figured out how to do [insert X] with Claude' has become a frequent refrain in discussions with my team. Claude is enabling my academic research group to acquire new skills and accomplish analysis tasks far more quickly."